"Building effective human-agent teams" is a collection on Claude Academy about people and AI agents working together as one team. It does three things. It teaches how such teams work, it shares insights from companies that already run them, including Anthropic and Slack, and it shows how to get started, either with Claude Tag or by building your own agent with Claude Managed Agents.